The `usage` objects that an application has logged from its Claude API calls can be turned into a free cost baseline. They are rolled up per task, not per request, since optimization is measured in cost per completed task. Four token counts are priced separately, each at its own rate: regular input, cache writes, cache reads and output. The rates and the cache multipliers are taken from the pricing page at the time of the audit, never from memory.